**Is a minor version bump of `anthropic-java` guaranteed not to break anything?**

*We auto-accept minor updates on the assumption that SemVer means only major versions can break us. Does that hold for the Anthropic Java SDK?*

It holds generally, but it isn't a guarantee. The Anthropic Java SDK follows SemVer (semantic versioning) conventions for the most part, while allowing two categories of backward-incompatible change into minor releases:

1. Changes to library internals that are technically public but were not intended or documented for outside use.
2. Changes that aren't expected to affect the vast majority of users in practice.

The first category matters if your code calls a class only because it happens to be public. Such internals can change incompatibly without a new major version.